# Intake call notes: a prospect wants EFS with its own bucket (Amazon Bedrock)

*A solutions engineer at a platform that serves Claude through Amazon Bedrock prepares for a call with Northwind, which wants Enterprise Frontier Safeguards (EFS). EFS keeps retained prompts and responses in customer-controlled storage.*

**Ask first: is Northwind a standard case?** Three situations make an end customer a different kind: it already has a user profile (the record that identifies an end customer to Anthropic), it buys API access from us, or it serves Claude to customers of its own. Separate guidance covers those, and we read it before starting the usual steps.

**Explain the order.** Onboarding runs once for each end customer and starts only after the S3 bucket and KMS key are chosen or set up. Since Northwind wants to hold both, its cloud work comes first.

**What we need granted to our AWS role**, so that we can save their bucket on their Bedrock project:

- On the key: `kms:GenerateDataKey` and `kms:Decrypt`.
- On the bucket: `s3:GetObject` and `s3:PutObject`, restricted to `amazon-bedrock-retention-storage-validation/*`.

**Likely mix-up.** Their team may put Northwind's account ID in `aws:SourceAccount`. The bucket policy and the key policy both need our platform's AWS account ID there.

**Set expectations on transcripts.** What lands in Northwind's bucket omits our system prompt and our tool definitions. Northwind will be reviewing Safety Cases because it holds the bucket and key, so its users' content must not go in our system prompt; its reviewers would not see it there.

**If Northwind prefers that we hold the bucket,** we create it in the same AWS account that sends the requests. In any other account, our transcripts can also lose the system prompt and tool definitions.